# Troubleshooting `events/poll`: empty truncated results and terminated subscriptions

This entry covers poll mode, the request/response delivery mode of the MCP Events extension (SEP-3415, created 2026-10-05). The SEP is Final and kept as a historical record, so the current MCP specification has authority where it differs.

## Symptom: the result has no events and `truncated` is `true`

```
{events:[], cursor:<fresh>, truncated:true, hasMore, nextPollMs}
```

This is a successful response that reports a gap. The server started from a later position than the cursor in the request, so some events were skipped. Poll mode always puts this report in the result body and never in a JSON-RPC error, so a client that inspects only errors will miss it.

The response does not identify the reason. The saved cursor may have aged out of the upstream's retention window, the request's `maxAgeMs` replay bound may have set a floor later than the cursor, or the server may have enforced its own ceiling on replay. All three look the same. The client should persist the fresh cursor and keep polling.

## Symptom: the next poll fails after access or the event type changed

A server ends a subscription when it revokes the principal's access, or when the event type is removed or changed incompatibly. A polling client learns of this through a JSON-RPC error response to its next `events/poll` request. An error for revoked access looks like this:

```json
{"code":-32024,"message":"Forbidden","data":{"reason":"Access revoked"}}
```

The other delivery modes nest an `error` of the same shape in a different carrier. Push mode sends `notifications/events/terminated` on the stream, and webhook mode POSTs a signed `{"type":"terminated",...}` envelope to the callback URL.